The owner of a small candle shop that sells online has heard that some holiday shoppers may be software acting alongside people, and he wants to know whether anyone close to a large commerce platform has said so.

One such statement appears in the claude.com listing for "Engineers, agents, and Black Friday: what Shopify learned at peak," a webinar dated December 3, 2026. The listing opens with scale: "Every Black Friday, millions of merchants run their biggest weekend on Shopify." It continues: "This year, AI agents shop alongside their customers." The customers in that sentence are the merchants' customers, and the claim is the listing's own, made for the year of that event. In the webinar, Farhan Thawar, Shopify's VP and Head of Engineering, shares what the weekend showed about Shopify's systems, people and agents.